A bill whose total cannot be read cannot be staged until someone supplies the total, even if the vendor and date are clear. Goods that arrived without a matching bill mean the bill is either still coming or was missed, and that is worth knowing before month close. One invoice number turning up twice, say as an emailed PDF and then on a monthly statement, marks a duplicate. All three points appear in the sample exception wordings of the ap-processor skill in Anthropic's small-business plugin.